A plugin marketplace that you add yourself has different allowed hosts depending on the Claude surface. For chat and Cowork, it can be a GitHub or GitHub Enterprise repository, or a public GitLab or Bitbucket repository. Claude Code takes any Git repository, GitHub shorthand, URL, or local path. These lists don't cover repositories that an organization syncs to distribute plugins, which follow different rules.